Rather than put one more dashboard in front of its security analysts, Anthropic's Detection Platform Engineering team gave them a natural language interface. Claude powers that interface and reaches Anthropic's internal systems directly via tool use. The team, led by Jackie Bow, spent several months building this detection and response platform, which is named CLUE, short for Claude Looks Up Evidence.